Jun builds two things on the Claude API for a dental group: a phone agent that books appointments and a tool that drafts reminder letters for staff. A change he tested shortened the slow tasks a lot and the ordinary ones hardly at all, and he has to decide where to ship it.

The Claude Cookbook's latency optimization notebook advises prioritizing the percentile that users feel more. p50 is the median task time, and p90 is the time that 90% of tasks finish within. A person on a call notices the long silences, so p90 matters most for the phone agent, and the change is worth shipping there. Someone waiting on a finished result feels the typical wait, so the letter tool should be tuned for p50. For stalls that are rarer still, the advice is to put a limit on the longest task.